**Quick cheat sheet, please: which numbers bound a workflow run in Claude Managed Agents?**

Four limits are documented for workflow runs, the background executions of agent-written programs in the dynamic workflows beta (`managed-agents-2026-04-01` header):

| Limit | Value |
| --- | --- |
| Threads working at once in one run | 64, a number the API doesn't guarantee |
| Agents a workflow starts over the run's whole life | 1,000 |
| Run lifetime | 24 hours by default, or the lifetime the agent sets |
| Runs open at once in a session | 10 by default |

The first three apply to a single run, and the last applies to the session. Treat 64 as a figure that your design shouldn't depend on. The server also enforces other workflow limits that aren't published.